**Decision guide: which Claude Code version does a keyboard workflow need?**

Several Claude Code keybinding actions have a minimum version. Match the workflow to the version before teaching a shortcut or adding it to a shared `keybindings.json`.

| Workflow | Action and default key | Context | Minimum |
| :- | :- | :- | :- |
| Group sessions by state or by directory | `agents:switchView`, Ctrl+S | `Agents` | v2.1.257 |
| Pin or unpin the selected session | `agents:togglePin`, Ctrl+T | `Agents` | v2.1.257 |
| Find sessions by name with the `n:` filter | `agents:find`, Ctrl+F | `Agents` | v2.1.288 |
| Rename the selected session | `agents:rename`, Ctrl+R | `Agents` | v2.1.288 |
| Jump to the previous or next group header | `agents:previousGroup` (Ctrl+Up, Meta+Up), `agents:nextGroup` (Ctrl+Down, Meta+Down) | `Agents` | v2.1.288 |
| Send the session the `/usage` recommendations Claude Code can apply | `settings:fixUsage`, F | `Settings` | v2.1.305 |
| Open the link under the conversation cursor | `selection:openLink`, Ctrl+] | `Scroll` | v2.1.348 |

For people who manage sessions in agent view, the screen that `claude agents` opens, v2.1.257 provides the `Agents` context with grouping and pinning. Anyone who also wants to search, rename or move between groups by key needs v2.1.288.

For people who watch plan consumption in `/usage`, D (`settings:periodDay`, last 24 hours) and W (`settings:periodWeek`, last 7 days) set the period of the plan breakdown. The F shortcut has a second condition beyond its version: the `/usage` footer must be offering a fix.

Keyboard link opening requires fullscreen rendering and depends on a cursor that also needs v2.1.348. Shift+Left (`selection:extendLeft`) shows that cursor at an empty prompt with nothing selected. Arrow keys move it, and Shift+arrow keys select text.